**Q: I sent `/recap` to Claude Code through my own chat thread and got a short refusal. It works fine in my terminal. What's going on?**

Claude Code 2.1.284 changed `/recap` to depend on how the command arrives. It declines with a short notice when it is relayed from a chat thread, and that includes your own thread. It also declines when it comes from a routine or a webhook. The command runs as before when it is typed in the terminal, the Claude apps, Remote Control, `-p` or an SDK host. Your terminal is on that second list and a chat relay is on the first, so type `/recap` in one of the places where it still runs.